**Keeping backgrounds behind people and overlays in front**

A custom Zoom layout usually needs a background image at the bottom, participant videos above it and interactive overlays on top. The Zoom plugin's Layers API reference arranges these at 0 for background images, 1 for participant videos, and 2 or higher for WebViews and interactive overlays. Because all three element types (participant, image, webview) are stacked in the same space and may overlap, the larger number decides which one is drawn over another. That number is the `zIndex` option of the Zoom Apps SDK Layers API draw calls.

```javascript
await zoomSdk.drawImage({ imageData, x: 0, y: 0, zIndex: 0 });
await zoomSdk.drawWebView({ x: 0, y: 0, width: 1280, height: 720, zIndex: 2 });
```